Suppose a Python application removed every beta name from its Skills API calls to the Claude API, yet responses still contain beta fields such as `display_title`. An older SDK can explain it: before Python SDK 1.2.0, calls made through the beta namespace send `skills-2025-10-02` automatically. Two fixes complete the migration. One is to call `client.skills`. The other is to upgrade to an SDK release that omits the header, which is the only case where staying on `client.beta.skills` works.